**Domain lists get merged across agents in a multiagent session. Does that happen to the fetch size cap and search location too?**

Those two are not merged. In Claude Managed Agents (beta), `max_content_tokens` caps how much page content `web_fetch` puts in the context, and `user_location` localizes `web_search` results. A thread in a multiagent session picks a single value for each, looking in this order:

1. its own tool configuration, when the value is set there
2. the agent that called it
3. the current configuration of the session's agent

So a subagent that sets its own `max_content_tokens` uses that number. A subagent that leaves `user_location` unset inherits its caller's value, and failing that, the session agent's current one.